Removing a stored setup token from the cluster and revoking it are separate actions for a Claude Enterprise MCP tunnel, done in that order. Deletion alone revokes nothing. The chart values need no edit either: keep `certificates.setupTokenSecret` as it is, because upgrades and syncs succeed later without the Secret. If you stored a token for this install, delete the Secret named `tunnel-setup` before the Owner revokes the token:

```bash
kubectl -n mcp-tunnel delete secret tunnel-setup
```